### Does the second model pick up mid-sentence?

*With Resumable Messages on, I pictured the fallback model continuing from wherever the first one stopped. Is that how it goes? And resumed requests keep the safety net, yes?*

Neither assumption holds. When Resumable Messages is turned on alongside server-side fallback (the Messages API beta that retries refused requests on another model), the fallback model starts the interrupted text again rather than continuing it. If your interface has already shown the partial text, plan for it to begin over.

Resumed requests also lose the retry in two cases. A request that resumes after hitting `max_tokens`, or after the server timeout, gets no fallback at all, so your code must handle a refusal there on its own.